A Claude model that is missing from the supported models of Amazon Bedrock's `bedrock-mantle` endpoint may still be on Amazon Bedrock, because the two endpoints don't serve the same set. The next place to look is the other endpoint, `bedrock-runtime`, and the AWS documentation page "Endpoint availability by models" matches each model to its endpoint. Two models found on `bedrock-runtime` alone are Claude Mythos 5.2 and Claude Fable 5.2.